**I'm planning to update our "linked" badge whenever Anthropic alerts us that a customer disconnected. Where do I subscribe to that?**

There's no such alert. Anthropic doesn't tell you when a customer unlinks your app under Linked billing, the beta Claude Platform OAuth feature that lets customers pay for Claude usage in your product through their own Claude organization. Checking whether customers are still linked is your job, so drive the badge from a check that you run yourself.

Without that check, your product may go on treating a customer as linked after the connection has ended. The Claude API refuses requests billed to such a customer and never bills you in their place.